Pods that the operator of an auction-listing tool just shut down keep coming back, and her edits revert on their own. She's trying to return her Kubernetes deployment to its earlier version.

A tool such as Argo CD can undo changes and restart what was stopped. A redeploy of an old self-hosted Claude Managed Agents release follows this order:

1. Turn off the tool's automated sync. Leave it off until everything runs again and the tool's source matches what was deployed.
2. For each environment, stop the dispatcher, which manages sandboxes, and end the sandbox pods.
3. Stop the servers.
4. Deploy the old server chart in a second terminal, and read the migration log in the first while Helm waits.
5. After Helm succeeds, deploy the sandbox chart for each environment.

If the log shows `cannot downgrade`, let Helm fail and restore a database backup instead.